A language tutoring app shows the first item of each reply as the tutor's message. After the developer turns on automatic summarizing of long chats, that first item is occasionally a recap of the lesson, and the actual answer sits second.

This is the expected shape under threshold compaction, the beta Claude Messages API feature (`compact_20260112` edit, header `compact-2026-01-12`) that summarizes older context at a token threshold. When it triggers, the assistant response's `content` opens with a `compaction` block that holds the summary. Ordinary blocks such as `text` follow:

```json
{
  "content": [
    {
      "type": "compaction",
      "content": "Summary of the conversation: The user practiced past tenses..."
    },
    {
      "type": "text",
      "text": "Based on our conversation so far..."
    }
  ]
}
```

The app should pick blocks by `type` and display the `text`. A summary can include confidential values, so it should not be shown to end users.